A university IT specialist is connecting a library search tool to Claude.ai. The campus login service lives at a bare domain with nothing after the slash, and the tool already points clients to it. She asks which addresses on that domain need to answer.

There are two candidates. According to a draft deprecation announcement in the anthropics/claude-ai-mcp repository (effective January 8, 2026), when an MCP (Model Context Protocol) server's Protected Resource Metadata (PRM) returns a root-level authorization server, such as the example `https://auth.example.com/`, Claude.ai's discovery URLs are, in order:

```
1. https://auth.example.com/.well-known/oauth-authorization-server
2. https://auth.example.com/.well-known/openid-configuration
```

Both are on the authorization server that PRM named, and neither has a path appended, because the returned URL has none. The list is shorter than the three URLs used when PRM returns an authorization server with a path.